A team that ran coding workloads on Claude Fable 5.1 at a higher effort level has a reason to test the bottom level after upgrading. Anthropic's testing found Claude Fable 5.2 scoring near those higher-effort Claude Fable 5.1 results while running at `low`. Its coding evaluation performance at that level also beats what earlier models managed there. Effort controls the model's thinking, tool calls, turn time, and token use, and your own evals should confirm whether `low` is enough.